A credit note is the document that a Claude Team plan organization receives when Anthropic refunds part of an invoice after that invoice has been issued. It references the original invoice. One example is a refund of the tax on an invoice after the organization is marked tax-exempt. Credit notes are among the billing documents for Team plans purchased directly on the web.